The ToolUniverse integration for Claude, a desktop extension in the Claude Desktop App, includes these biological databases: UniProt for protein knowledge, Ensembl for genomic data and annotations, RCSB PDB for protein structures, ChEMBL for bioactive molecules and drug discovery, NCBI databases (GenBank, RefSeq, and the SNP database), and Gene Ontology for biological process, function, and location annotations. All are third-party resources, and ToolUniverse takes no responsibility for their accuracy, completeness, or continued availability.